**Briefing: cross-border data terms in Anthropic's compliance-check skill**

*Subject.* The compliance-check skill, part of the legal plugin in Anthropic's knowledge-work-plugins repository, has a checklist for Data Processing Agreements (DPAs). Several of its items concern where personal data goes. The skill offers workflow help rather than legal advice and says to verify current requirements with authoritative sources.

*Location.* Processing locations should be specified and acceptable. A DPA that names none leaves data free to be processed anywhere, so the skill's standard position is to require disclosure. This check belongs to a group of practical considerations that also covers liability and term alignment with the main services agreement, required security standards or certifications such as SOC 2 or ISO 27001, and adequate insurance.

*Mechanism.* The DPA should identify how transfers are justified: standard contractual clauses (SCCs), an adequacy decision, binding corporate rules (BCRs) or another valid mechanism. Where SCCs apply, the checklist expects the current EU set, the June 2021 version, with the appropriate module selected from C2P, C2C, P2P or P2C. Outdated SCCs count as an invalid transfer mechanism.

*Assessment.* Transfers to countries without adequacy decisions call for a completed transfer impact assessment. Gaps that it identifies should be addressed by supplementary measures, which may be technical, organizational or contractual. The UK International Data Transfer Addendum should be included if UK personal data is in scope.

*Other regimes.* Among the laws that the skill lists for monitoring, China's PIPL is marked by strict cross-border transfer rules, data localization requirements and CAC oversight. Australia's Privacy Act is characterized differently, by the Australian Privacy Principles (APPs) and a notifiable data breaches scheme.